# Exercise set: from an empty project to an uploadable MCP resource

Each exercise assumes an application that runs its own Model Context Protocol (MCP) client and has to turn an MCP resource into a file object for upload. The Anthropic SDK's client-side MCP helpers include a resource-to-file function for this. Name the install command and the helper.

**1. A TypeScript project with no dependencies.**
Answer: both SDKs are needed, so run `npm install @anthropic-ai/sdk @modelcontextprotocol/sdk`. The helper is `mcpResourceToFile(resource)`.

**2. A C# project whose author planned to add only `Anthropic.Mcp`.**
Answer: that package contains the helpers, while the MCP client comes from the official `ModelContextProtocol` package. Run `dotnet add package Anthropic.Mcp` and `dotnet add package ModelContextProtocol`, then call `BetaMcp.ResourceToFile(resource)`.

**3. A PHP project managed with Composer.**
Answer: the helpers rely on the official MCP PHP SDK. Run `composer require "anthropic-ai/sdk" "guzzlehttp/guzzle:^7" "mcp/sdk"` and call `BetaMcp::resourceToFile($resource)`.

**4. A Ruby project managed with Bundler.**
Answer: `bundle add anthropic mcp` brings in the official `mcp` gem that the helpers use. The method name is plural: `Anthropic::Mcp.resource_to_files(resource)`.

**5. Give the helper name alone for Python, Go and Java.**
Answer: `mcp_resource_to_file(resource)` in Python, `mcp.ResourceToFile(resource)` in Go, and `BetaMcp.mcpResourceFiles(resource)` in Java.